**Why `WebFetch` is refused during a watch, and when the limits lift**

Connectors, `WebSearch` and `WebFetch` are among the tools that Claude Code refuses when Claude works on a pull request unprompted during a `/ship` or `/steward` watch. On those turns only a short list of `git` and `gh` commands is allowed. Typing a message in a terminal session while Claude is idle switches these restrictions off for the answer, and for any background task result that arrives meanwhile. With auto mode on, a merge by Claude may be allowed in that window. To read the restrictions while the watch runs, type `/ship terms`.